Thousands of scanner findings, many of them duplicates, sit in front of a two-person application security team that wants to try AI without risking core systems. According to Anthropic's "Seven security projects for defenders to start now" (December 18, 2026), AI can help at each stage of patching by deduplicating and validating findings, writing the tests that are missing, and proposing fixes. The post advises a gradual rollout: start with low-risk systems, measure how often the fixes hold, and widen the scope as the evidence supports it. It frames the work as "the defender's loop." A team makes a one-time investment in a threat model and a sandbox, and those two things support a repeating cycle of discovery, verification, triage, and patching.